# Comparison: Who Starts Each Request/Response Pair in Zoom RTMS

Seven pairs in Zoom RTMS's RTMS_MESSAGE_TYPE enum consist of a request (`_REQ`) and a response (`_RESP`). The values below are those listed in the data-types reference of the RTMS skill in the partner-built Zoom plugin for Claude.

| Purpose | Request | Response | Request sent by |
|---|---|---|---|
| Signaling handshake | 1 SIGNALING_HAND_SHAKE_REQ | 2 SIGNALING_HAND_SHAKE_RESP | Client |
| Media handshake | 3 DATA_HAND_SHAKE_REQ | 4 DATA_HAND_SHAKE_RESP | Client |
| Session state | 10 SESSION_STATE_REQ | 11 SESSION_STATE_RESP | Client |
| Heartbeat | 12 KEEP_ALIVE_REQ | 13 KEEP_ALIVE_RESP | Server |
| Stream state | 19 STREAM_STATE_REQ | 20 STREAM_STATE_RESP | Client |
| Graceful stream shutdown | 21 STREAM_CLOSE_REQ | 22 STREAM_CLOSE_RESP | Client |
| One participant's video | 28 VIDEO_SUBSCRIPTION_REQ | 29 VIDEO_SUBSCRIPTION_RESP | Client |

Six of the seven begin on the client, and the server answers. The heartbeat runs the other way: the server sends the ping as type 12, and the client returns the pong as type 13.

In every pair the response number is one higher than the request number. The enum's value 0, UNDEFINED, is the default and belongs to no pair.

State information can arrive in two ways. A client that wants the session state or stream state asks with type 10 or type 19. Separately, the server reports changes with STREAM_STATE_UPDATE (8) when the stream state changes and SESSION_STATE_UPDATE (9) when the session state changes.

VIDEO_SUBSCRIPTION_REQ serves two purposes, since the same message type subscribes to or unsubscribes from a single participant's video stream.